Two surprises are normal when a Claude Enterprise team first reads its plugin list over the API. One is an extra entry that the deployment logs never mention, which may be a plugin that a member or an administrator added in claude.ai. The other is the absence of a plugin that Anthropic publishes, since those are left out by design. Both follow from how the Plugins API defines its inventory.